`agent.updated` fires in Claude Managed Agents webhooks (beta) only when a new version of an agent is published; an update that creates no new version leaves it silent. It belongs to a group with `agent.created`, `agent.archived` and `agent.deleted`, all of which follow the lifecycle of the agent resources in your workspace. They are separate from the agent events that a session's event stream delivers.